**Worked example: Pluto reads a flat group in Claude Enterprise**

Pluto is the example organization in Claude Academy's course on deploying Claude Enterprise. Its analytics (the dashboard, Analytics chat, and the Analytics API) report what members actually do with Claude, and Pluto reads them against its rollout objective to see whether adoption is spreading or stalling in a few groups.

**The goal.** A pace goal says which groups should be active by when, and what counts as on track or behind, against a signal that can actually be read. Pluto's goal is every unit returning weekly by quarter's end, read monthly on active members by group.

**The observation.** Four weeks in, most groups on the dashboard are active and climbing. Ops is flat, with about ten percent of its members active.

**The reading.** Active members, by group, is a breadth signal: it concerns how many members use Claude, and it shows whether adoption is spread out or concentrated in one group. A low value points to access and awareness. Pluto therefore does not assume that the rollout failed, and it asks the Ops lead.

**The cause.** Most of Ops is field staff, and competing priorities have kept them from their team enablement session. They either don't know Claude exists or haven't been trained to use it.

**The fix.** In a case like this, the remedy is usually enablement and not a settings change: a replay of the company workshop, or a targeted session.

**The counter-case.** Had Ops been a team that once had access and stopped coming back, the same ten percent would have called for the opposite interpretation.